Rule R6, "Invisible modifications", in the math reference of Anthropic's `k12-lesson-differentiation` skill states: "Same story / same context / same core problem across levels. Only the supports differ." Three things may vary: scaffolds on the worksheet, teacher conferring supports and extension prompt depth. Three must not: the problem context, the core question and the structural challenge the standard targets. Numbers are the same by default. They may change for the Below tier only if the mathematical structure is fully preserved, so fractions, for example, are not converted to whole numbers.